A data migration copilot gives Claude the bash tool. One database dump takes many minutes, so the developer marks that call's result `status: "running"` and intends to follow up. The Claude Messages API responds with a 400 `invalid_request_error` whose message includes `only when the call's tool is a custom tool that the request defines`.

Async tools, where a call gets a running result first and further results later, apply only to custom tools defined in the request. Calls to other tools can't be async. The bash tool is one example, and the wait tool (always named `wait`) is another.

The fix is to edit `messages` so that the bash call's results are replaced by one final result. As with any ordinary tool call, that result goes out once the tool has finished, which here means after the dump completes.